`whiteboard:write:admin` is one of Zoom's classic OAuth scopes, the named permissions that give a Zoom app access to particular APIs. The partner-built Zoom plugin for Claude, kept in the anthropics/knowledge-work-plugins repository on GitHub, lists it in its classic scopes reference with the description "Update or trash my whiteboard". Two APIs are associated with it: Update whiteboard basic information and Delete a whiteboard.